Priya, a data analyst, has cloned Anthropic's `anthropics/cwc-workshops` GitHub repository for a 45-minute contest in which an AI agent mines diamonds in Minecraft. The `agent-battle/` folder is full of scripts and directories, and she wants to know which one she is supposed to change.

She needs only `my_agent.py`. It holds the `AGENT = dict(...)` block, which the Agent Battle README calls "your whole interface". Agent Battle is a workshop on Claude Managed Agents: the participant configures an agent, and Anthropic's cloud runs it and drives a local Minecraft bot. Priya opens the file, writes `system` (the system prompt) inside that block, and runs it again:

```bash
python3 my_agent.py
```

Each run lasts 5 minutes and posts to the leaderboard. The time cap and the start position are fixed by the bot and enforced by the leaderboard, so nothing in `my_agent.py` controls them.